A 1Password prompt appears while Claude is working in the browser, names a specific vault item, and offers three choices: approve, swap in a different login, or deny. Biometrics confirm whichever option the user picks. The prompt shows up because Claude reached a login page and asked 1Password for the credential instead of having the user type it. This approval flow belongs to 1Password for Claude, in beta on paid plans with Claude Desktop on macOS and Claude in Chrome.